In each entry from the Claude API's List Connector Request Requesters endpoint, `status` reads `pending` until the member's request is decided, then `approved` or `denied`. `resolved_at` gives the decision time as an RFC 3339 datetime string and is null while the request is pending. `resolution_id`, prefixed `rsln_`, identifies the decision that answered the request; it is null in the same cases as a Connector Request's `resolution_id`. The endpoint is in the beta Connectors API, available only to Claude Enterprise organizations without HIPAA readiness enabled.